`detect.py` runs the Detect stage of m5-onboard, the M5Stack provisioning skill in Anthropic's cwc-makers plugin. It enumerates serial ports and keeps only USB-UART bridges (CH9102 vendor `0x1A86`, Silabs CP210x `0x10C4`, FTDI `0x0403`) or the ESP32-S3 native USB-JTAG interface (`0x303A`). It then probes with esptool to confirm the chip. Port names vary by operating system: `/dev/cu.usbmodem*` on macOS, `/dev/ttyACM*` or `ttyUSB*` on Linux, and `COMx` on Windows. The pyserial library abstracts that difference.